Recruiting is one of the tasks that research teams can work on without leaving their AI environment. Two tools carry the word in their names, `build_recruiting` and `check_recruiting_feasibility`, and two refer to external panels, `build_external_panel_audience` and `decide_external_panel_applicants`. Alongside them sit `create_population`, `add_people_to_study`, `append_note_to_participant` and `cancel_incentive`. These recruiting and participant tools come from the Rally MCP plugin (rally-mcp) in the Claude marketplace.